In-car voice directions never involve stored documents or queued bulk work, so the platform engineer at a navigation startup wants both capabilities shut off entirely for that workspace. Her draft blocks creation only, which leaves the remaining operations undenied.

A full files-and-batches lockdown on Claude Platform on AWS denies nine IAM actions in the `aws-external-anthropic` namespace, four for files and five for batches:

```json
{
  "Version": "2012-10-17",
  "Statement": [
    {
      "Effect": "Deny",
      "Action": [
        "aws-external-anthropic:CreateFile",
        "aws-external-anthropic:GetFile",
        "aws-external-anthropic:ListFiles",
        "aws-external-anthropic:DeleteFile",
        "aws-external-anthropic:CreateBatchInference",
        "aws-external-anthropic:GetBatchInference",
        "aws-external-anthropic:ListBatchInferences",
        "aws-external-anthropic:CancelBatchInference",
        "aws-external-anthropic:DeleteBatchInference"
      ],
      "Resource": "arn:aws:aws-external-anthropic:us-west-2:123456789012:workspace/wrkspc_01AbCdEf23GhIj"
    }
  ]
}
```

She replaces the ARN with her own workspace's. Because this Deny-only policy grants nothing, the role also keeps an Allow policy, such as `AnthropicInferenceAccess`, for synchronous inference.